**A teammate enabled a plugin in Claude and it synced to their app, but I see no download event in the Compliance API. I assumed every fetch was logged. Is this a bug?**

That is expected, because `claude_plugin_downloaded` doesn't record every fetch. A plugin that the member enabled in Claude is already on the `GET /v1/compliance/activities` feed as `claude_plugin_enabled`, and its later delivery by a client's background sync is not recorded again. Search for `claude_plugin_enabled` to find your teammate's action.

Two other cases also produce no `claude_plugin_downloaded` activity: re-syncs, and fetches that only display the plugin's files in the browser.